An audiobook publisher's script calls `claude-mythos-preview` to write chapter blurbs, and a colleague's script calls `claude-fable-5-2` for back-cover copy. Both results end up in one catalog importer that accepts only JSON with known keys. The developer who owns the importer currently retries whenever a reply fails to load.

Structured outputs on Claude Platform address the cause: each request carries a JSON schema, and Claude's response follows it. Both scripts already use supported models. In the Mythos family, support covers `claude-mythos-preview`, `claude-mythos-5`, `claude-mythos-5-1` and `claude-mythos-5-2`. In the Fable family, it covers `claude-fable-5`, `claude-fable-5-1` and `claude-fable-5-2`. In the Python SDK, each script passes its model ID as `model` to `client.messages.parse`, supplies a Pydantic class for the catalog entry as `output_format`, and takes the result from `response.parsed_output`.